An administrator named Devon switched on the setting that fills Claude Code's model menu from the company proxy. Most models appeared, but one that his team had published under the in-house name `team-default` is missing, and he suspects that the proxy is broken.

The missing entry follows from how gateway model discovery filters. With `CLAUDE_CODE_ENABLE_GATEWAY_MODEL_DISCOVERY=1` set, Claude Code queries the LLM gateway for its model list at startup and adds to the `/model` picker the IDs that contain `claude` or `anthropic`. The name `team-default` contains neither word, so discovery skips it. A model with another name is added as a custom model option instead.

One more condition is worth checking. If a `modelPicker` lineup replaces the picker's built-in options, Claude Code does not add the discovered IDs to the picker, even the ones that match.